**Requesting Messages API usage through claude.googleapis.com**

To retrieve Messages API usage from a shell on Google Cloud (Anthropic managed), you need a Google Cloud project for the URL, a Google access token for the `Authorization` header, and a start time. One command combines them:

```bash
curl -G https://claude.googleapis.com/v1/projects/$ANTHROPIC_GOOGLE_CLOUD_PROJECT/locations/global/claudeOrganization/invoke/v1/organizations/usage_report/messages \
    -H 'anthropic-version: 2026-10-21' \
    -H "Authorization: Bearer $(gcloud auth application-default print-access-token)" \
    -d 'starting_at=2024-10-30T23:58:27.427722Z'
```

What it calls is the legacy Get Messages Usage Report endpoint. Compared with a call to `api.anthropic.com`, only the URL and the bearer token differ. The Usage and Cost Analytics API (`GET /v1/organizations/analytics/usage`) is preferred for anything new.